Left without clear direction, Claude can have trouble deciding which parts of a legal document belong in a summary, since no one summary is the correct one for a given document. A developer avoids this by settling in advance exactly what information the summary has to include. In planning legal summarization with Claude, this step is known as determining the details to extract.